# Troubleshooting: CLAUDE.md is missing from the system prompt in a logged Claude Code request

**Symptom.** You log an API request made by Claude Code, search the system prompt for a sentence from your CLAUDE.md project instructions, and find nothing. The wording of your output style is absent too.

**Cause.** This is expected. The system prompt holds the instructions Claude reads ahead of your conversation on every request: how to use tools, how to behave safely and how to format responses. It is also the first layer of the prompt cache. CLAUDE.md files and output style instructions don't belong to it. Claude Code delivers both inside the conversation as system reminders, which are context messages it adds itself.

**Where to look.** Search the messages instead. A system reminder takes one of two forms in the log:

- It sits inside a user message, wrapped in `<system-reminder>` tags.
- On some models, it is a separate message with the `system` role.

**What else you may see there.** Several other items reach Claude as system reminders, so they are normal in a log:

- text that a hook returned as `additionalContext`
- the list of available skills
- a note saying that a file Claude edited earlier has since changed on disk
- the attribution lines for commits and pull requests

**If you do want to change the system prompt.** Editing CLAUDE.md won't do it. Pass `--append-system-prompt` to add your text to the system prompt, or `--system-prompt` to replace the system prompt.